**State that outlives a request: the retention status of agent memory**

By default, a Claude Managed Agents session begins with a fresh context, and whatever state the agent accumulated disappears when the session ends. Memory stores change that by giving the agent persistent memory, so that prior mistakes, domain context and user preferences are still available in later sessions. The feature has beta status, and the status is the same whichever model the agent runs on.

A fresh context does not mean that nothing is stored. Sessions are stateful resources, and the transcript of a session remains until the developer deletes it. What the next session's agent starts with and what the platform keeps are separate matters.

Two eligibility statements describe how this data is classified. The first concerns zero data retention, abbreviated ZDR. Memory stores are not eligible for it, with a single exception for self-hosted Managed Agents under Legacy ZDR. Both parts of that exception matter, since it names a deployment style (self-hosted) and a specific arrangement (Legacy ZDR). The second statement concerns HIPAA. Memory stores are not eligible, and the ineligibility is wider than memory alone: it covers all Managed Agents sub-features. The HIPAA statement lists no exception.

These statuses apply to three endpoints:

| Endpoint | ZDR | HIPAA |
| --- | --- | --- |
| `/v1/agents` | Not eligible, apart from the Legacy ZDR exception | Not eligible |
| `/v1/sessions` | Not eligible, apart from the Legacy ZDR exception | Not eligible |
| `/v1/environments` | Not eligible, apart from the Legacy ZDR exception | Not eligible |